**Q: Skill upload to Claude keeps failing. Causes?**

A custom skill is uploaded to Claude as a ZIP file containing the skill folder, and these are the common reasons the upload fails:

- The ZIP file exceeds size limits.
- The skill folder's name doesn't match the skill name.
- The required `skill.md` file is missing.
- The skill name or description contains invalid characters.

Compare the folder name with the skill name, confirm that `skill.md` is included, look over the name and description for invalid characters, and check the size of the ZIP. Then package the folder again and retry the upload.